Dozens of ad variants, covering every permutation for one image, come from a single click once two inputs are in place: the frame of the creative has been specified, and the headline copy variations have been pasted in one time from a Google Sheet. The tool that does this is a Figma plugin that Austin Lau, a growth marketer at Anthropic, created using Claude Code.